**I assumed that when Audience Strategies sped up its music report with Claude, it had to narrow the scope. Is that what happened?**

No, the scope grew. Anthropic's case study on Audience Strategies says the "State of Electronic Music" report, the company's annual study of the UK electronic music sector for the Night Time Industries Association, covered 30% more topics than previous reports. At the same time, the work per interview shrank: preparation and analysis fell from 2 hours to 25 minutes for each interview with Claude's help. Both figures come from Anthropic's account of the company's use of Claude Enterprise.